Writing your own summarization prompt for threshold compaction, the beta automatic summarization feature of the Claude Messages API, discards the default one. On Claude Opus 5.6 and Claude Sonnet 5.6, three directions go with it: omit values that the system prompt or system messages forbid revealing, preserve the rule guarding each such value, and allow content that the user shared. Repeat all three in the text that you pass as `instructions` on the `compact_20260112` edit.